One verdict request per governed inference request, made ahead of inference, is what a Claude Enterprise organization's AI security server receives while **Check prompts and tool calls** is on, as it is by default. Without that setting, the check doesn't fire. In Inference hooks this event is called `prompt`. Two other events complete the set of three: `tool_call`, for tool calls in Claude's response, and `file`, for the beta file checks.